`tool_result` blocks pair one-to-one with the `tool_use` blocks of a computer use response (`computer_toolset_20260801`) on the Claude API. Each result identifies its call through `tool_use_id`, and the full set belongs in the next `user` message. The API rejects a request that leaves even one call without an answer, returning an `invalid_request_error`. An agent loop, the code that runs calls and returns results, therefore has to iterate over all the blocks; reading just the first makes its next call fail.